An internal tool at a marketing agency has three buttons: draft a prompt from a short brief, polish an existing prompt, and turn a prompt into a reusable template. Each button calls the Claude API. A developer investigating why all three now fail finds these paths in the code:

```
/v1/experimental/generate_prompt
/v1/experimental/improve_prompt
/v1/experimental/templatize_prompt
```

These are the experimental prompt tools APIs, for generating, improving, and templatizing prompts respectively. Anthropic announced on July 17, 2026, that they would be retired on August 17, 2026, together with the legacy Workbench in the Claude Console. Once removed, the endpoints answer every request with an error. The failures are therefore the expected result of the retirement, and the fix is to take these three calls out of the tool instead of retrying them.